A general counsel at a mid-sized manufacturer has a team of four lawyers who already use Claude, and she wants something built for the agreements that cross their desks every week. Browsing the plugins section of the Claude marketplace, she finds Definely, whose listing describes it as "Structured contract review tools for legal teams." The description matches her need, since the plugin is aimed at lawyers and at contract review in particular. The listing explains that Definely works through an MCP server, the server that offers its tools to AI assistants, and that this server gives assistants access to contract structure. To set it up, she goes to the listing at claude.com/marketplace/plugins/definely and uses the "Add to Claude" link, which opens in a new tab.